**Q: Paging inputs for a Python MCP tool that lists things: which fields, what bounds?**

Two fields, `limit` and `offset`, in the pattern shown by the Python MCP server guide of Anthropic's mcp-builder skill (in the anthropics/skills repository). For tools that list resources, it defines a Pydantic input model:

```python
class ListInput(BaseModel):
    limit: Optional[int] = Field(default=20, description="Maximum results to return", ge=1, le=100)
    offset: Optional[int] = Field(default=0, description="Number of results to skip for pagination", ge=0)
```

`limit` is the maximum number of results to return. It defaults to 20 and is constrained to the range 1 through 100. `offset` is the number of results to skip; it defaults to 0, must be at least 0, and carries no upper bound in this example.